"The key works from my terminal, so why does the agent get rejected?" asks a developer at a hardware startup. Her firmware bug-triage agent connects to `mcp.linear.app`, and she stored the same Linear API key that her command-line calls use.

The terminal and the agent are talking to different auth systems. Her calls go to the service's REST API, which accepts its native API keys. Claude Managed Agents connects to the hosted MCP (Model Context Protocol) server, and hosted servers such as `mcp.linear.app` and `mcp.notion.com` typically require OAuth bearer tokens instead. The credential in the vault, the store from which Anthropic injects secrets, therefore typically has to be an OAuth bearer token for that MCP server. A wrong token won't stop the session from being created; the MCP auth failure shows up as a `session.error` event.